New customers can lose the ability to link to a live Linked billing app after what seems like a small edit. In the Claude Platform OAuth beta, new connections get restricted to test users until Anthropic gives approval, and they remain restricted if Anthropic says no. Permissions and client authentication can be edited without this effect. The four fields that cause it are the name, logo, homepage, and redirect URIs, because changing any of them starts a review, unless your organization has invoiced billing.